**Q: Our workload identity pool lives in one project, so I figured Claude Tag's Google Cloud access ends at that project. True?**

It doesn't end there. With a Google Cloud identity in Claude Tag's federated agent access, Claude can reach a resource in any project that grants the identity access, and that includes a project outside your organization. Hosts such as `storage.googleapis.com` serve every Google Cloud customer, so allowing a host picks a service without picking a project. To limit the identity's reach, bind a Principal Access Boundary policy. That policy limits reach for the permissions Google lists. Also allow only the hosts of the services Claude needs on the connection.